`->getItems()` in PHP, `.data` in Ruby and `.await` in Rust share a limitation on Claude Admin API lists: each yields a single page of results. When a list, such as the members of an Anthropic organization, runs past that page, the remaining items are not included. Every one of the three SDKs has an auto-paging counterpart that fetches all pages:

| SDK | One page | All results |
| --- | --- | --- |
| PHP | `->getItems()` | `->pagingEachItem()` (0.55.0+) |
| Ruby | `.data` | `.auto_paging_each` |
| Rust | `.await` | `.auto_pager()` |